**Q: We have dozens of deferred tools and edit their definitions often. At what moment does one start to matter for thinking-block validity on Claude Fable 5.2?**

It matters from the moment something names it. Claude Fable 5.2 has preserved thinking, so the Claude API compares `system`, `tools` and earlier messages with what each replayed `thinking` block recorded. A tool declared with `defer_loading` is left out of that comparison while it remains unnamed. Three things end the exemption: a tool result, a tool-search result, or a `tool_addition` that names the tool.

From then on it is compared like any other tool, and a changed definition is a mismatch. Track which deferred tools each conversation has named, and keep those definitions fixed.